Setting up automations, fixing overspending and figuring out a portfolio are three uses that the Claude marketplace listing gives for the Era Context plugin. A fourth use begins with a goal: the user tells Claude what it is and, according to the listing, gets their full financial life in context. The same listing calls Era Context a secure place to manage finances.